Choosing how Claude should deliver a piece of work comes down to what happens next. If the goal is to download an Excel spreadsheet, a Word document, a PowerPoint presentation or a PDF and open it in another app, the capability that fits is Claude's file creation. If the goal is to open the work within Claude, watch it update there as changes are made and pass it to others with a link, the right form is an artifact, the kind of output Claude shows in a window beside the conversation.